`models.retrieve` on the Anthropic Python SDK client returns one model's details from the Models API. For turning off thinking, the useful part is `capabilities.thinking.types`, read after confirming that `capabilities` is present. Its `disabled` and `between_tools` members each have a `supported` attribute that shows whether the model, here Claude Haiku 5.5, takes that value as `thinking.type`.

```python
model = anthropic.Anthropic().models.retrieve("claude-haiku-5-5")

if model.capabilities:
    print(model.capabilities.thinking.types.disabled.supported)
    print(model.capabilities.thinking.types.between_tools.supported)
```

A value reported as unsupported causes a 400 error on the Messages API.